**Q: Do we have to put our HR handbook's MCP server on the public internet just so Claude can search it? We can't give it a public endpoint.**

No. A Model Context Protocol (MCP) server that can't have a public endpoint is what an MCP tunnel is for. An internal knowledge base like your handbook is a typical example: Claude should search it, its MCP server is private, and the tunnel gives Claude a path to that server. The tunnel's connections start inside your network, so your firewall needs no inbound rules.

MCP tunnels are available in Claude Enterprise and are in research preview on Claude Platform. If the server were already reachable from the internet, you'd connect to it directly instead.